Priya has a free weekend, a freshly wiped laptop and a small bug fix she wants to contribute to an open-source GitHub action. Before she clones anything, she wants to know what her machine needs.

The project is Claude Code Action, a general-purpose Claude Code action for GitHub pull requests and issues, kept in the anthropics/claude-code-action repository. Its CONTRIBUTING.md lists four prerequisites for contributors:

- The Bun runtime.
- Docker, for running GitHub Actions locally.
- act, which the project's test script installs automatically.
- An Anthropic API key, for testing.

In practice Priya installs Bun and Docker herself and has an Anthropic API key ready. She can leave act off her manual list, because the test script takes care of installing it.